Cox Communications gives its teams default guidance on choosing a large language model (LLM). Head of AI Eric Pace stated it in Anthropic's June 25, 2026 Q&A: "if you're going to use an LLM in the cloud, use Anthropic through Amazon Bedrock unless there's a specific reason to deviate." The guidance applies to LLM use in the cloud, and it leaves room for an exception when a team has a specific reason.